**`onlisttools`, `oncalltool` and the `App` constructor**

`app.onlisttools` and `app.oncalltool` are the MCP Apps SDK handlers for registering app tools (tools Claude calls to change an open MCP App) with hand-written JSON Schema. `onlisttools` returns the tool definitions, and `oncalltool` runs each call. The handlers don't validate arguments, so the `oncalltool` code must check them. A third piece is required: the `App` constructor receives `{ tools: { listChanged: true } }` as its second argument, shown here in TypeScript.

```ts
const app = new App(
  { name: "Shopping list", version: "1.0.0" },
  { tools: { listChanged: true } }
);
```